If you are listing what leaves your network while you run the Claude Managed Agents service yourself, include the session ID, the agent ID, and the environment ID. These identify a session along with the agent and environment that it uses. They accompany the conversation, with its tool inputs and results, when a self-hosted Claude Managed Agents server sends a model call to the Claude API.